**Q: One `cse_...` ID vanished from the remote sessions list overnight. Any route left to its transcript through the Compliance API?**

No. When a cloud session stops appearing in `GET /v1/compliance/apps/sessions/remote`, it has been deleted, and the Claude Compliance API can no longer retrieve its transcript.

Calling `GET /v1/compliance/apps/sessions/remote/{session_id}/messages` for it returns a 404 of type `not_found_error` with the message `Remote session not found.` Deletion is only one trigger for that response. You also get it when the `cse_...` ID does not exist, when the session belongs to an organization the calling key cannot read, and while the session's `status` is still `pending`. The `pending` case resolves once the session starts.